A journalist writing about free software asks what happens when a country's law will not honor a license's "no guarantees, no damages" wording as written. She suspects the protection simply vanishes.

The GNU General Public License version 3 (GPLv3) has a fallback in section 17, "Interpretation of Sections 15 and 16." Section 15 is the disclaimer of warranty and section 16 is the limitation of liability. If they cannot be given local legal effect according to their terms, reviewing courts "shall apply local law that most closely approximates an absolute waiver of all civil liability in connection with the Program." There is one exception: the fallback does not apply when a warranty or assumption of liability accompanies a copy of the program in return for a fee. She can check the wording in THIRD_PARTY_NOTICES.md in Anthropic's anthropics/skills GitHub repository, which reprints GPLv3 for FFmpeg 7.0.2.